The §16 reporting questions in the cold-start-interview skill of Anthropic's corporate-legal plugin cover three points. Claude asks who tracks §16 filer transactions (the user, outside counsel, IR or a combination), what internal target the company sets for getting Form 4 filed, and whether the insider trading policy requires pre-clearance and who approves it. Alongside the Form 4 question, the skill notes that the SEC requires filing within 2 business days and that internal targets are often tighter.